Each lead generation job on a WordPress site has its own skill in one Claude marketplace plugin. Blog opt-ins go to `wordpress-blog-traffic-lead-capture`, form improvements to `wordpress-contact-quote-form-optimizer`, follow-up drafts to `wordpress-lead-follow-up-builder`, URL audits to `wordpress-lead-generation-audit`, measurement of qualified leads to `wordpress-lead-quality-attribution`, and lost leads or notifications to `wordpress-missing-leads-troubleshooter`. These six make up WordPress Lead Generation & CRO - Automations.app.